The Analyst Handoff is output B of the prospect-intake skill in Anthropic's Claude for Financial Advisors plugin, an internal document for the firm's analyst team. Per-Account Line Items gives the full consolidated detail: account type/custodian, each holding with shares/units, value, cost basis, fees, statement date and restrictions. Data Quality Flags calls out problems per account or line item. Inferred vs. Read marks figures that required inference as inferred and figures from a prior conversation as from that conversation; everything else is read-off-file by default.